**GKE 1.37.2-gke.1325000 and an unfinished `v1beta1` move**

GKE 1.37.2-gke.1325000 is the version that calls for recovery if a cluster running self-hosted Claude Managed Agents reaches it with the move to the Agent Sandbox `v1beta1` API incomplete. Start by seeing what the cluster serves:

```bash
kubectl api-versions | grep agents.x-k8s.io
```

Output with both `v1alpha1` and `v1beta1` means that the stored versions need fixing. Output with `v1beta1` alone means two jobs: reinstall the sandbox chart in every environment whose install still uses `v1alpha1`, and update owner references (step 6 of the move) in the rest. Check the migration afterward in either case.